**The `--format` flag of `mcpdo`**

`--format` selects the output style of `mcpdo`, the experimental MCP Inspector connection client. `--format text` is the default and is human-readable, with ANSI styling on a TTY unless `--plain` is passed or `NO_COLOR` is set. `--format json` prints the pretty-printed payload with no `{ result }` envelope around it, and is intended for scripts and agents.

```bash
mcpdo @my-server tools/list --format json
mcpdo @my-server tools/list --plain
```